A junior developer copies a setup line from a colleague to give Claude Code some room booking tools. The two dashes standing alone in the middle look like a typo, and he can't tell which options belong to which program:

```bash
claude mcp add --scope user rooms -- \
  uvx --from "mcp[cli]==2.4.0" mcp run /path/to/server.py
```

The line adds an MCP server, a program that provides tools to Claude, and the lone `--` is deliberate. It divides the command into two halves. The half before it is for Claude Code itself: `--scope user` is the scope, which makes the server available in all his projects, and `rooms` is the name that labels the server's tools. The half after it is the command that starts the MCP server, so `--from` belongs to `uvx`. He only needs to swap `/path/to/server.py` for the file's full path on his computer.